**Is there a faster way to find something on the Config page?**

*Honestly, I spend ages hunting through Config in Claude for Government. Half the time I remember roughly what a setting does but not what it's called or where it lives.*

Try the search box on the Config page, which Claude for Government release 2026.08.28.1 added. It finds a setting by its name or by its description, and it takes you to that setting. Since descriptions are searched too, you don't need the exact label: words from the setting's description can be enough to locate it, without first working out which part of the page holds it.